**Opting out of Claude Code's built-in ripgrep**

Claude Code started relying on its own built-in ripgrep search tool by default on August 18, 2025, with version 1.0.84. No action was needed to get the built-in version, since it was the default. Users who did not want that behavior were given one way to opt out, which was to set `USE_BUILTIN_RIPGREP=0`.